The plan summary from the first `terraform apply` of `customer-bucket-setup-gcs.tf`, which sets up Google Cloud customer-owned storage for Enterprise Frontier Safeguards (beta), decides your answer at the prompt. Reply `yes` only to this line:

```
Plan: 42 to add, 0 to change, 0 to destroy.
```

For any other plan, reply `no`, download the file again on top of the old one, and rerun both `terraform` commands. Contact your Anthropic account team if the plan still doesn't match.